**What an `estrg_` ID refers to**

An identifier such as `estrg_01SDCCSbTxrXDpWc1phhtcfK` comes from registering a bucket for Enterprise Frontier Safeguards customer-owned storage (beta) through the Admin API, and you should keep it for subsequent steps. The same response includes `display_name`, `provider_config`, `created_at` and `updated_at`. For an example freshly registered Amazon S3 bucket, `setup_template_version` is `null` and the status type reads `pending_configuration`. The object's `type` is `external_storage`, Anthropic's record of the bucket.